A world history teacher notices that students who finish early sit idle, because the extra task is described only in his own notes. Rule R5 in the social studies reference of Anthropic's `k12-lesson-differentiation` skill requires an anchor activity for these students. It is a standard-aligned task for early finishers, not busywork: for example, an additional source to analyze, a "so what?" extension question, or a connection to a current event. The activity is written student-facing in `shared.anchor_activity` and printed on every worksheet, and it also appears in the teacher plan. An anchor activity that exists only as a plan description counts as a failure, which is his situation. Under R5, students on all three tiers find the task on the page in front of them.